**Availability limits of mid-conversation system messages**

Mid-conversation system messages, the `{"role": "system"}` entries that change instructions or tools while keeping the Claude API prompt cache, are not offered on every model. Claude Sonnet 5 lacks them. An application on an unsupported model has two paths. One is migrating to a model that supports these messages. The other is editing the system prompt or the tools directly and accepting that the cache is invalidated from the edited level on, following the order `tools`, `system`, `messages`.